On September 30, 2026, Anthropic advised users of an older Sonnet model to migrate to Claude Sonnet 5.5. The advice came with a deprecation announcement that scheduled the older model's retirement on the Claude API for November 30, 2026. To find affected code, search configuration and source files for `claude-sonnet-4-5-20250929`, the ID of the deprecated model, Claude Sonnet 4.5.